A climbing-gym chain tries its membership agent on one machine, then prepares to move it to a cluster. The developer wonders where the options edited on that machine will live afterward.

Self-hosted Claude Managed Agents reads the server's settings from a single YAML file, and its location depends on how the server is deployed. With Docker Compose, it is `compose.config.yaml`, found in the extracted archive beside `docker-compose.yml`. With Kubernetes, the file is the `server.config` value of the server Helm chart, so the developer edits it inside the values file.

For help with individual keys, the top of the archive holds `cma-server.example.yaml`, which annotates the common ones. Credentials are the exception to the move: they stay out of the settings file in both deployments and reach the server through environment variables or the identity that the cloud attaches to the host.